**Q: Just checking before I read through a run folder: workers in /math-proof:siege don't get the ledger or earlier answers, only their own question and the problem?**

Correct. In the siege skill of the math-proof plugin, a worker sees its query file followed by the complete problem statement and nothing else: no running summary, no ledger of claims, no other results, no other round. So the judge must make each query self-contained. Any prior result or partial argument the query builds on is included inline, with long passages spliced in from the answer file using the shell rather than retyped. The problem statement itself is not copied into the query, since the worker already gets it.